Two requests land on a telecom engineer's desk in the same week. A network colleague wants to see how Zoom's CRC ports are being used, and the internal communications manager wants figures on team chat volume.

Each request matches a Zoom classic OAuth scope, meaning a named permission for an app, with a single associated API. The classic-scopes reference in the partner-built Zoom plugin for Claude (anthropics/knowledge-work-plugins) gives these pairs:

```
dashboard_crc:read:admin   Get CRC port usage
dashboard_im:read:admin    Get chat metrics
```

`dashboard_crc:read:admin` views all users' usage statistics of CRC, which answers the network colleague. `dashboard_im:read:admin` views all users' usage statistics of team chat messages and message types, which answers the communications manager. Both APIs also appear under the broad `dashboard:read:admin` scope, but these two narrower scopes list nothing beyond the calls the engineer needs.